**Q: Is there any way to see my organization's Claude rate limits from a script instead of looking them up by hand?**

Yes. The Claude API has an endpoint called List Organization Rate Limits, which you call as `GET /v1/organizations/rate_limits`. It returns the Messages API rate limits for your organization as JSON. The response holds a `data` array of entries, each carrying the limit values for one group, such as a model family or the Message Batches API. All four query parameters (`group_type`, `model`, `limit` and `page`) are optional, so a bare request returns every entry in one page:

```bash
curl https://api.anthropic.com/v1/organizations/rate_limits \
    -H 'anthropic-version: 2026-10-21' \
    -H "Authorization: Bearer $ANTHROPIC_API_KEY"
```